**`prefix_binding_mismatch` and its two entry types**

The reason `prefix_binding_mismatch` means that what came before a thinking block isn't what the block recorded, and the problem is yours to fix. It shows up in the Claude API's `input_transformations` array (beta header `thinking-binding-controls-2026-08-01`) for models with preserved thinking, such as `claude-opus-5-6`. Two `type` values go with it:

- `thinking_dropped`: the API dropped the block.
- `thinking_mismatch_allowed`: Claude read the block unchanged, and it's billed. This type appears only when `prefix_mismatch_behavior`, the setting that controls failing blocks, is unset, and only on some models.